Running the MongoDB Atlas fraud-review notebook for Claude Managed Agents without an API key in the environment does not stop it. This Claude Cookbook notebook, published June 22, 2026, only warns when it finds no Anthropic credentials, then leaves the Anthropic Python SDK or the `ant` CLI to resolve them when `Anthropic()` is constructed. An API key, an auth token and a profile (such as the `ant` CLI's workload-identity federation) are all accepted. The matching variables are `ANTHROPIC_API_KEY`, `ANTHROPIC_AUTH_TOKEN` and `ANTHROPIC_PROFILE`.

```python
from anthropic import Anthropic

client = Anthropic()
```